Setting `propagation` to `False` in the Anthropic Python SDK's `open_telemetry` client option stops the SDK from adding trace context and baggage headers to its requests:

```python
client = Anthropic(open_telemetry={"propagation": False})
```

Spans are unaffected, and the SDK goes on emitting them. A typical reason to do this is HTTP client instrumentation that already sends those headers. Propagation is on by default. Every Anthropic SDK has the option apart from C#.